A request in Claude Code may depend on tools from a Model Context Protocol (MCP) server that hasn't finished its background connection. Claude holds off until that server is ready and then continues. Your configuration determines where the pause occurs. Under the default setup, where tool search is on, it happens within the call to `ToolSearch`. When tool search isn't in use, a separate tool named `WaitForMcpServers` does the waiting.